**Which env vars does a Kubernetes pod need for Claude WIF? Is the workspace one optional?**

A pod authenticating to the Claude API through Workload Identity Federation (WIF) uses this set:

```yaml
env:
  - name: ANTHROPIC_IDENTITY_TOKEN_FILE
    value: /var/run/secrets/anthropic.com/token
  - name: ANTHROPIC_FEDERATION_RULE_ID
    value: fdrl_...
  - name: ANTHROPIC_ORGANIZATION_ID
    value: 00000000-0000-0000-0000-000000000000
  - name: ANTHROPIC_SERVICE_ACCOUNT_ID
    value: svac_...
  - name: ANTHROPIC_WORKSPACE_ID
    value: wrkspc_...
```

`ANTHROPIC_IDENTITY_TOKEN_FILE` points at the projected service account token that Kubernetes mounts in the container. The federation rule ID starts with `fdrl_`, the organization ID is a UUID (the zeros above are a placeholder), and the Anthropic service account ID starts with `svac_`.

As for your second question, `ANTHROPIC_WORKSPACE_ID` becomes required when the federation rule covers multiple workspaces. Its value starts with `wrkspc_`.